**Q: Will Anthropic actually run my MCP server after I submit it, and does it gather any information about it?**

You give permission for both when you submit. The Anthropic Software Directory Terms, which apply to MCP servers, Skill folders, plugins, apps, and other software submitted to an Anthropic directory, include three authorizations on this point. Anthropic may review and test your software in accordance with the terms. It may collect and use functional metadata about the software in order to improve the Anthropic Services. And it may share that functional metadata with its users, so you should not assume that such metadata about your MCP server stays internal to Anthropic.